**Reading a plugin option from a piped hook command**

*Claude Code plugin hook, needs a pipe, so it has no `args`. How do I get at my `webhook_url` option?*

Read it from the environment. Plugin option values are available as `$CLAUDE_PLUGIN_OPTION_<KEY>`, so a `webhook_url` option becomes `$CLAUDE_PLUGIN_OPTION_WEBHOOK_URL`. A hook without `args` runs in shell form, and its shell expands the variable:

```json
{
  "type": "command",
  "command": "/path/to/report.sh | /path/to/notify.sh \"$CLAUDE_PLUGIN_OPTION_WEBHOOK_URL\""
}
```

Don't write `${user_config.*}` in a shell-form `command`: the hook fails with an error instead of running (shell-form commands substituted those values only before v2.1.207). The alternative is to set `args`, which switches the hook to exec form, where `${user_config.*}` is substituted. Exec form has no shell, though, so it won't interpret your pipe.